**Why Microsoft 365 sign-in survives a Claude Desktop restart**

A user who quits Claude Desktop on 3P and reopens it does not face a new Microsoft sign-in for each session. The reason is that the Entra tokens from the earlier sign-in persist on the device, where Claude Desktop has encrypted them using the secure storage that the operating system provides. If an administrator configured two entries, each one holds its tokens in a separate store. This is how the local Microsoft 365 connector, the server built into the app, handles its tokens.